Adding a second model to an Amazon Bedrock workload calls for a new question to AWS if the plan is to run it with no Amazon S3 bucket connected. The earlier answer doesn't carry over automatically. AWS may have confirmed zero data retention for Claude Opus 5.6, but a team can't assume that other models share it. In the Enterprise Frontier Safeguards (EFS) beta on Bedrock, the team asks AWS first and uses the additional model without a bucket only after that.